Lucía maintains an internal billing service, and after an update the checklist of steps that her assistant used to keep has disappeared. She uses Claude Code through Amazon Bedrock. Version 2.1.354 changed `sonnet` and `opusplan` to Sonnet 5.6 in most Bedrock regions, where they had used 4.5, and on Claude Platform on AWS, where they had used 4.6. That switch turns the to-do list off. Lucía keeps the list by setting:

```
CLAUDE_CODE_ENABLE_TODO_TOOLS=1
```

The move to Sonnet 5.6 has a second effect on Bedrock. Terminal and VS Code sessions moved to Sonnet 5.6 there start in auto mode if no mode is set. To stop that, she sets `disableAutoMode` to `"disable"`.